**Are overlapping credentials allowed inside one Claude Tag Bundle?**

Most are, with two exceptions that return `409` on add or update. The first is a credential whose hosts and path prefixes are exactly the same, in any order, as those of another credential that isn't read-only. The second is a credential that covers a host already covered by a read-only credential (one the API can read but not change), whatever paths either uses.

The Claude Tag API (beta, Claude Enterprise organizations only) accepts every other overlap. When several credentials match Claude's request, Claude Tag sends the one that comes first in the order of precedence. Among credentials at the same level, you can't pick the one it sends.